GoPlus AgentGuard, a plugin in the Claude plugin marketplace, is described in its listing as an AI-agent security framework. It exposes its functions as MCP (Model Context Protocol) tools, which cover four jobs. The first is scanning skills. The second is looking up and managing a trust registry. The third is evaluating runtime actions against policy, and the fourth is simulating Web3 transactions.